**Briefing: freee's Code with Claude session on rebuilding SaaS for AI**

**Speaker.** Ryu Yokoji, Co-Founder and CAIO of freee, presented the session at Code with Claude.

**Subject.** freee is rebuilding its product from the ground up. The goal, in the words of the session description on claude.com, is to become "the SaaS that AI finds easiest to use." SaaS stands for software as a service, meaning software that customers use as an online service.

**Intended result.** The description gives the purpose of the rebuild in two linked parts: back-office work finishes itself, and only the outcome reaches the customer. This is stated as the aim of a rebuild that is in progress.

**Topics Yokoji walked through.** The session had three listed themes.

1. *The design philosophy behind freee-mcp.* freee released freee-mcp as official OSS, short for open-source software, and Yokoji covered the thinking behind its design.
2. *Guardrails for core operations.* He discussed the guardrails, or limits and controls placed on what an AI does, that let AI fully run core operations. Accounting and payroll are the two examples given of such operations.
3. *Customers as builders.* He also addressed a shift in the role of freee's customers, who are described as becoming builders.

**How the themes divide.** Each theme concerns a different part of the rebuild. The first is about a piece of software that freee has published, the second is about the conditions under which AI runs accounting and payroll work, and the third is about the people who use freee's product.